**Workspace contacts and Prospector records compared**

The contact-research skill in the Common Room plugin (Anthropic's knowledge-work-plugins repository) draws on two kinds of record, and what Claude can report depends on which one holds the person.

| | Contact in Common Room | Person found only in Prospector |
|---|---|---|
| When it is used | First | After no Contact matches |
| Search by email | Yes | No, nor by profile URL |
| Activity | Available | None |
| Scores | Available | None |
| Spark | Where `sparkSummary` is populated | None |
| Steps 2–5 | Run | Skipped |

A Contact record carries behavioral data. The `recentActivities` property lists the contact's own activities, newest first, and leaves out those of the user's team. For a set window, the last 60 days by default, Claude queries Activity with `contactId`, `activityTime` and `activityIsUserInitiated` true. Web behavior covers a different span: `recentWebVisitsNumber` is the visit total and `recentWebPages` the top 5 pages for the last 12 weeks. Spark, read through `sparkSummary`, adds professional background, influence signals and one of five personas: Champion, Economic Buyer, Technical Evaluator, End User or Gatekeeper. When the user asks how engagement has changed over time, `recentSparkSummaries` is requested too.

Prospector is the fallback. Claude first says, "Common Room doesn't have a record for this person." It then needs a name and company to go on. An email's domain can stand in for the company, leaving the name to ask for, while a LinkedIn URL, a handle or a bare name leads Claude to ask for the name and company. Because Prospector lacks activity, scores and Spark, the skill drops the property, Spark, account-context and conversation-angle steps and uses its "Not in Common Room" output.